After a noisy launch weekend, an operations analyst named Ingrid wants to know how many error reports one service took in each hour and how many were turned away. The `sentry-api` skill reference in Anthropic's claude-tag-plugins repository lists a Sentry endpoint that returns event counts over time for a single project:

```
GET /api/0/projects/{org}/{project}/stats/
```

Here `{org}` and `{project}` are the organization and project slugs. The `stat` parameter chooses what is counted: `received`, `rejected` or `blacklisted`. The `since` and `until` parameters bound the period, and `resolution` is one of `10s`, `1h` or `1d`. Ingrid asks for hourly counts once per statistic and compares them, adding `since` and `until` for the weekend:

```
GET /api/0/projects/acme/backend/stats/?stat=received&resolution=1h
GET /api/0/projects/acme/backend/stats/?stat=rejected&resolution=1h
```